**Troubleshooting: malformed `completion/complete` params in MCP 2026-07-28**

These checks apply to a Model Context Protocol (MCP) client that sends `completion/complete`, the request for argument completion options.

**`argument` was sent as a bare string.** Writing `"argument": "py"` does not fit the schema. The field is an object with two required strings: `name`, naming the argument, and `value`, the text used for completion matching. The correct form is `{"name": "language", "value": "py"}`.

**`ref` holds only a prompt name.** The field takes a `PromptReference` or a `ResourceTemplateReference`. For a prompt, send an object with its type and name, as in `{"type": "ref/prompt", "name": "code_review"}`.

**An earlier choice is missing from the request.** If the user has already picked a language and is now completing a framework, the earlier value goes in `context`. This parameter is optional, and so is its `arguments` field, which lists previously resolved variables of a prompt or URI template. These three members of `params` ask for frameworks matching `fla` given `python`, and the required `_meta` must be sent next to them:

```json
"ref": { "type": "ref/prompt", "name": "code_review" },
"argument": { "name": "framework", "value": "fla" },
"context": { "arguments": { "language": "python" } }
```

**Resolved values sit at the wrong level.** `"context": {"language": "python"}` skips a layer. The pairs belong inside `context.arguments`.

**A context value is not a string.** Keys and values in `context.arguments` are both typed as strings, so a number, boolean or nested object does not match the declared shape.